**How can I see what's really inside my GCP identity token before trying the Claude API exchange?**

Run this from inside the workload. It requests the token from the metadata server and decodes the payload:

```bash
curl -sS -H "Metadata-Flavor: Google" \
  "http://metadata.google.internal/computeMetadata/v1/instance/service-accounts/default/identity?audience=https://api.anthropic.com&format=full" \
 | jq -rR 'split(".")[1] | gsub("-";"+") | gsub("_";"/") | @base64d | fromjson'
```

Compare three claims with your Claude Platform Workload Identity Federation setup:

- `iss` should be `https://accounts.google.com`.
- `aud` should be `https://api.anthropic.com`.
- `email` should equal the address in your federation rule, the resource that binds the Google service account to an Anthropic service account.

After those check out, run the exchange at `POST /v1/oauth/token`.